**The `.claude-plugin/` directory**

Inside a Claude plugin folder, `.claude-plugin/` holds exactly one thing: the manifest, `plugin.json`. Skills, commands, and the MCP server configuration don't belong there. They go at the plugin's top level, as in this layout for a plugin named `expense-reports`:

```
expense-reports/.claude-plugin/plugin.json
expense-reports/skills/file-expense/SKILL.md
expense-reports/commands/
expense-reports/.mcp.json
```

The manifest's location also matters for publishing, because Anthropic's directory accepts a plugin only when its manifest is at `.claude-plugin/plugin.json`.